The **Beta** badge on an MCP tunnel's page in claude.ai identifies a research preview tunnel. So does the label **Beta token**, and so does a page that lacks a **Connect tokens** section; one sign is enough. A tunnel of this kind has its own path for upgrading from research preview. Read that upgrade guidance first, before you begin replacing the tunnel's certificate authority (CA) in Claude Enterprise.